**Google tokens have no groups: what to match on**

Tokens signed by Google carry no groups, so a self-hosted Claude Managed Agents server needs another claim to identify your callers, and that claim is `sub`. The `email` claim won't do, since a company address can belong to a personal account. GitHub Actions also uses one `issuer_url` for every customer, and there a value exclusive to your callers, such as `repository_owner_id`, serves. The chosen claim is set in the issuer entry's `groups_claim`:

```yaml
groups_claim: sub
```